Three categories come out of an inbox triage in Anthropic's email add-in: messages that need the user's own response, messages for which Claude can draft something, and messages that are noise. The sorting happens when the user asks Claude to triage the inbox. The add-in that does this is Claude for Outlook, which Anthropic released as a public beta on all paid plans.